**So once we decide which reviews need a human and which go to Claude, we can lock that policy in, right?**

Fiona Fung advised against treating it as fixed. Speaking at Code w/ Claude SF 2026 as Director of Engineering for Claude Code and Claude Cowork, she described her team's code review norm as "trust but verify," with Claude handling style, bugs and tests while humans reviewed where domain expertise was important. She added that it is important to continually evaluate this split, because the right balance of trust versus verify will keep changing as the models improve. In her words, "What you need humans for today might look different with the next model."